# Design note: one shared advisor definition for agents on different Claude models

**Context.** Several agents in a codebase call the Claude Messages API with the advisor tool (beta, header `advisor-tool-2026-03-01`). Each agent's executor, the model that performs the task, is different: Claude Fable 5, Claude Opus 5.6, Claude Mythos 5.1 and Claude Fable 5.2. The team wants a single Python tool definition naming the advisor, the model that gives mid-generation guidance.

**Option A: `claude-opus-5`.** This covers the Fable 5 and Opus 5.6 agents, because Opus 5, Opus 5.5, Opus 5.6, Fable 5 and Mythos 5 are all valid advisors for one another. (Sonnet, Haiku and Opus 4.x models can't advise that group.) It fails for the Mythos 5.1 agent, since Fable 5.1 and Mythos 5.1 executors accept no Opus, Sonnet or Haiku advisor.

**Option B: `claude-fable-5-1`.** This adds the Mythos 5.1 agent. A 5.1 executor has four advisors: `claude-mythos-5-2`, `claude-fable-5-2`, `claude-mythos-5-1` and `claude-fable-5-1`. The Fable 5.2 agent remains uncovered. Fable 5.2 and Mythos 5.2, the models for demanding reasoning and long-horizon agentic work, can be advised only by `claude-fable-5-2` or `claude-mythos-5-2`.

**Option C: `claude-fable-5-2` or `claude-mythos-5-2`.** These two are the only models that every executor in the advisor tool's compatibility list accepts, so either one covers all four agents.

**Decision.** Use option C:

```python
tools = [
    {
        "type": "advisor_20260301",
        "name": "advisor",
        "model": "claude-fable-5-2",
    }
]
```

**When to revisit.** Without the Fable 5.2 agent, option B becomes valid for the remaining three. With only the Fable 5 and Opus 5.6 agents left, option A works too.